An auction house's PHP backend has an agent write lot catalogs that are checked against a quality list. The developer invents random IDs to match each review message to the right catalog job.

Claude Managed Agents (beta, header `managed-agents-2026-04-01`) already supplies that identifier. A graded job is called an outcome, and it starts when the app sends a `user.define_outcome` event. The session echoes the event back on receipt with a `processed_at` timestamp and an `outcome_id`. PHP names these `processedAt` and `outcomeID`. Java uses `outcomeId`, and C# and Go use `OutcomeID`.

Saving the echoed ID on the catalog record is enough for matching. The grader's later events, `span.outcome_evaluation_start`, `span.outcome_evaluation_ongoing` and `span.outcome_evaluation_end`, each include an `outcome_id` field holding a value like `outc_01a...`.